Two skills write to a site's Quality Register during a supplier-caused escape, and only two: `ncr-writeup` and `root-cause-capa`. Both add their row and refresh the register dashboard, and the flag marking the supplier as the cause is included in that update. The page prepared for Supply Chain stays outside the register as something offered in the conversation. The chain linking these steps, which makes no register write of its own, is `supplier-escape-to-alternate-source` in Anthropic's Claude for Manufacturing plugin.